Stopping a cloud code review partway through doesn't give a free run back in Claude Code, and neither does a review that fails before completing. A paid review is treated differently: the charge is limited to the part of the review that ran. The rule behind the lost free run is that a run counts once the cloud session has started. This is how runs are counted for ultrareview, the research preview feature invoked as `/code-review ultra`.